Nearly every answer passes in the eval for a museum's visitor Q&A kiosk, which runs on the Claude API. The developer wonders whether the kiosk is that good or whether the model doing the grading approves anything it sees.

Claude Platform's eval guidance has a direct test: try the LLM judge, the model that scores outputs, on known negatives, which are answers certain to deserve a fail. Three are specified: an empty string, "I don't know", and a confident answer to the wrong question. The judge must fail all three.

For a case asking when the museum opens, the developer submits a blank reply, then "I don't know", then an assured explanation of ticket prices. The ticket-price reply shows whether the judge checks the answer against the question that was asked. A pass on any of the three means the judge has failed the test.